Moving a Claude Managed Agents (beta) integration from PHP to Go, or the other way, changes how the code gets to agents. Anthropic's PHP SDK uses the `->` operator and lowercase names, which gives `$client->beta->agents`. Anthropic's Go SDK uses dots and capitalizes both names after the client, which gives `client.Beta.Agents`.